**`--system-prompt` and `--append-system-prompt`**

`--system-prompt` and `--append-system-prompt` are two flags that the Claude Code Base Action (`anthropics/claude-code-base-action`) accepts through its `claude_args` input. The first sets a custom system prompt. The second appends text to the default system prompt. The README pairs the prompt "Build a REST API" with a custom one:

```yaml
claude_args: |
  --system-prompt "You are a senior backend engineer. Focus on security, performance, and maintainability."
  --allowedTools "Bash(git:*),Read,Glob,Grep"
```